After a refactor, a fitness-coaching app's Go server assembles its Claude API call in several helper functions, and the one that picks the model is never invoked. Its developer expects an empty model name in the captured body but finds no model key at all.

That is how the Anthropic Go SDK treats this kind of field. Maps, slices, string enums such as `Model`, and every struct other than `time.Time` are tagged `omitzero`, meaning a zero value is not serialized. Being required makes no difference for these types: the empty value is still left out, and the SDK does not check that required fields were filled. An empty `Messages` slice that was never assigned vanishes the same way. The fix is to assign both:

```go
params.Model = anthropic.ModelClaudeOpus5_6
params.Messages = []anthropic.MessageParam{
	anthropic.NewUserMessage(anthropic.NewTextBlock("Plan my leg day.")),
}
```